**Someone asks the Zoom plugin about breakout rooms on the web. What gets checked first?**

Two pieces of context come first, according to the Component View breakout rooms reference in the partner-built Zoom plugin for Claude, found in Anthropic's `knowledge-work-plugins` repository. One is the user's role in the meeting: host or participant. The other is which view of the Zoom Meeting SDK for web they use: Client View (`ZoomMtg`) or Component View (`ZoomMtgEmbedded`). Both answers shape what is possible. The reference describes breakout rooms as a host-controlled feature, and it says programmatic control often depends on having APIs supported for the particular view type.